**Direct resources and resource templates in MCP**

Resources in the Model Context Protocol (MCP), the data that servers expose as model context, support two discovery patterns. Direct resources are fixed URIs that point to specific data. Resource templates are parameterized URIs that allow flexible queries.

```
calendar://events/2027-06
travel://activities/{city}/{category}
travel://activities/Barcelona/museums
```

The first line is a direct resource that returns calendar availability for June 2027. The second is a template that returns activities by city and category. The third fills in that template and returns all museums in Barcelona.